**I return an empty object from all my hooks when there's nothing to decide. Is that fine for the worktree creation one too?**

That event is different. In the Claude Agent SDK, a hook callback registered for `WorktreeCreate` must return `hookSpecificOutput.worktreePath`, meaning a `worktreePath` field inside the `hookSpecificOutput` object. `hookSpecificOutput` is the part of a callback's return value that controls the current operation, and the fields it takes depend on the event type.

The usual advice to return `{}` when a callback has no opinion fits an event like `PreToolUse`, where the empty object leaves the decision to the normal permission flow. An empty object contains no `worktreePath`, so it doesn't meet the `WorktreeCreate` requirement.